**Q: I run a tutoring bot on the Claude API. There's a rulebook that's identical for everyone, a lesson plan chosen when a session starts, and whatever the student just typed. How do I arrange those so caching pays off?**

Sort them by how often they change. Claude API prompt caching is a prefix match, so a change invalidates everything after it.

- **Rulebook (never changes):** place it early in the prompt, before any breakpoint. A breakpoint is a `cache_control` marker that ends a cacheable prefix.
- **Lesson plan (changes per session):** place it after that global prefix and cache it per session.
- **Student's latest input (changes per turn):** place it at the end, after the last breakpoint.

Putting the lesson plan first would invalidate the cached rulebook whenever the plan differs.